**Q: I assumed tres-invoice-bill-matching would also explain what a transaction did and help me hook up NetSuite. Is that right?**

No. The `tres-invoice-bill-matching` skill in the TRES Finance plugin for Claude Code is limited to matching or closing invoices and bills against blockchain transactions, and its description hands neighbouring tasks to other TRES skills. A general explanation of a transaction belongs to `tres-tx-story`. Ingesting a blockchain explorer link into the ledger belongs to `tres-explorer-tx-to-ledger`. Setting up the ERP connection itself, meaning the link to an accounting system such as NetSuite, belongs to `tres-settings-management`. Your two tasks therefore go to `tres-tx-story` and `tres-settings-management`, and the matching skill comes in once you want to pair a transaction with an invoice or bill.